Fifteen tools, all for fetching or searching, appear on one revenue plugin's page in the Claude marketplace. Their names use the verbs fetch, search and get, as in `fetch_kaia_meetings`, `emails_search` and `account_get_by_id`. The data they reach consists of users, opportunities, accounts, prospects, sequences, emails and Kaia meetings. This tool set belongs to the Outreach plugin for Claude, and the data is Outreach data.